Diego, a junior developer at a real estate agency, moved the "join tour" button to a new screen in the company's React Native app. The Zoom features behind that button worked before the move and now do not.

One thing to check is where the component sits. The button's component calls `useZoom()`, a hook in the Zoom Meeting SDK for React Native, and components that call `useZoom()` must be wrapped in `ZoomSDKProvider`. The React Native troubleshooting guide in the Zoom plugin, from Anthropic's knowledge-work-plugins GitHub repository, lists this check under the heading "Provider/hook misuse."

Diego searches the project for every call to `useZoom()` and traces each calling component upward through its parents. If the new screen renders outside `ZoomSDKProvider`, he restructures the tree so that the provider wraps it.